By habit, a developer at a landscaping franchise saves a zip of the quote-builder add-on into a dated folder before each release, so past builds can be found again. The folder already has gaps.

For a Claude Enterprise organization, the only kind it serves, the Plugins API exposes a plugin's version history directly. Four endpoints replace the folder:

```http
POST /v1/organizations/plugins/{plugin_id}/versions
GET  /v1/organizations/plugins/{plugin_id}/versions
GET  /v1/organizations/plugins/{plugin_id}/versions/{version}
GET  /v1/organizations/plugins/{plugin_id}/versions/{version}/content
```

The first uploads a new version, and the second lists the history. The third looks up a single version, while the fourth, ending in `/content`, downloads that version's files. To recover an old build, the developer lists the history, picks a version, and requests its content. An Enterprise Admin API key with `read:plugins` can make the three `GET` calls, including the download. Uploading accepts `write:plugins`.